A Model Context Protocol (MCP) client that supports the UI extension with the MIME type `text/html;profile=mcp-app` tells the server so by listing `io.modelcontextprotocol/ui` under `extensions`, beside ordinary capabilities like `roots`. Following SEP-2133, created 2025-01-21 and preserved as a Final historical record, that declaration travels in `params.capabilities` of the client's `initialize` request. The `params` fragment below uses protocol version `2025-06-18`:

```json
"params": {
  "protocolVersion": "2025-06-18",
  "capabilities": {
    "roots": {
      "listChanged": true
    },
    "extensions": {
      "io.modelcontextprotocol/ui": {
        "mimeTypes": ["text/html;profile=mcp-app"]
      }
    }
  },
  "clientInfo": {
    "name": "ExampleClient",
    "version": "1.0.0"
  }
}
```